Hoping for friendlier error messages, a contributor to the Anthropic SDK for Rust adds code that inspects each reply before using it. REVIEW.md in Anthropic's anthropic-sdk-rust repository marks as Important a new runtime check of an API response, including a model's tool input, or a new runtime type check of input the caller's types cover, where the code could go on without it. A clearer error for a value that would fail anyway isn't a reason, and neither is being more idiomatic or more robust.

Four cases fall outside the rule:

- a null check on an optional value
- a value that decides a security or permission question
- a tool runner parsing a model's tool input into the tool's declared type
- reading into an error body that may not be an object, where that read would otherwise throw, though the fields it reads still pass through as-is